The Claude API usage tier change of June 26, 2026, which reduced the tiers to Start, Build, and Scale, moved most organizations to a higher tier, according to Anthropic. The company also stated that "nobody ends up with lower limits than before." Its claim about higher tiers covered most organizations, while its claim about limits not dropping covered all of them.